The tool use cycle with Claude on Amazon Bedrock has four stages. Claude first requests a tool, which is a function the developer has described to it with a tool schema. The developer's server then executes that tool and returns the results to Claude. Last, Claude incorporates the returned information into its final response to the user. In the Python example from the Claude Academy Bedrock course, the tool is `get_current_datetime` and the final response states the date and time that the tool reported.